**Q: An old config of mine has `cleanupPeriodDays: 0`, and Claude Code now throws a validation error on it. It accepted that before. What happened?**

Claude Code 2.1.89, released April 1, 2026, changed `cleanupPeriodDays: 0` in settings.json so that it was rejected with a validation error. Earlier versions did accept the value, but with a side effect that was easy to miss: it silently disabled transcript persistence, so session transcripts weren't being kept and nothing said so.

The error is intended behavior on 2.1.89 and later, not a fault in your install. To clear it, open settings.json and either remove the `cleanupPeriodDays` entry or stop using `0` as its value.